Security teams that already operate monitoring tools, data loss prevention (DLP) systems, and security information and event management (SIEM) systems can, Anthropic says, feed data about their organization's Claude use into those same tools. The features that Anthropic lists for this kind of oversight are audit logs, OpenTelemetry, an Analytics API, and a Compliance API. Together they make up the visibility and logging part of Claude Enterprise.